**Troubleshooting: the Anthropic Ruby SDK repository has no upgrade steps for version 2**

*Symptom.* A developer maintains a Ruby application that uses the Anthropic Ruby SDK, the software development kit whose code lives in the `anthropics/anthropic-sdk-ruby` repository. Wanting to move the application to version 2 of the SDK, the developer opens the repository's migration note and finds a "Migration guide" heading with a single sentence under it and no list of steps.

*Cause.* The note in the repository is a pointer. Its one sentence tells readers who are upgrading to version 2 to follow the migration guide in the Claude API docs. The instructions themselves are published there, so the short note is not a sign of a broken checkout or a truncated download.

*Fix.*

1. Confirm that the target of the upgrade is version 2 of the Ruby SDK, since that is the version the note refers to.
2. Open the Claude API docs and find the migration guide for the Ruby SDK.
3. Carry out the upgrade by following that guide.

*If a teammate asks where the steps are.* Send them to the migration guide in the Claude API docs. Sending them to the migration note in `anthropics/anthropic-sdk-ruby` only adds a hop, because that note redirects them to the same guide.